The Zoho PageSense MCP connector can manage experiments and personalization workflows, provided it has the required permissions. Its Claude marketplace listing gives the purpose of this management as improving website engagement and conversions. The same listing describes the connector as a way for AI assistants to analyze and optimize website visitor behavior using natural language.